`client.beta.dreams.retrieve` fetches a dream by ID in the Python SDK, and calling it repeatedly is how an application tracks progress. A dream is a research-preview Claude Managed Agents job that builds a reorganized memory store from an existing store and past session transcripts. Because the job is asynchronous and typically lasts minutes to a few hours, depending on how many transcripts go in, the call belongs in a loop:

```python
while dream.status in ("pending", "running"):
    time.sleep(10)
    dream = client.beta.dreams.retrieve(dream.id)
    print(f"status={dream.status} input_tokens={dream.usage.input_tokens}")
```

Each pass prints the current status and the input token count.